`persist(cursor)` is the final step when backfilling (paging through older activities in) the Claude Compliance API Activity Feed, and it runs only after the loop exits. In pseudocode:

```text
cursor = stored_cursor
loop:
  if cursor is not null:
    page = GET /v1/compliance/activities?after_id={cursor}&limit=100
  else:
    page = GET /v1/compliance/activities?limit=100
  store(page.data)
  if page.last_id is not null:
    cursor = page.last_id
  if not page.has_more: break
persist(cursor)
```

Inside the loop, each page is stored before `cursor` advances, and a null `last_id` leaves `cursor` as it was. With no stored cursor, the request omits `after_id`.